An auction house's lot-entry tool needs Claude's replies in a fixed JSON shape, and its developer also compares back-to-back requests by hand to investigate caching. He wonders what the built-in options leave on Anthropic's side.

The options are structured outputs and cache diagnostics (`diagnostics` on `/v1/messages`). They are the two Claude Messages API platform features rated "Yes (qualified)" for zero data retention, under Legacy ZDR and the beta EFS ZDR. That rating means prompts and Claude's outputs are not stored, while one bounded technical artifact is held briefly so the feature can work.

For structured outputs, the artifact is the JSON schema, cached for up to 24 hours since last use. The feature is HIPAA eligible, and protected health information must stay out of schema definitions. For cache diagnostics, it is a fingerprint of cryptographic hashes and token-count estimates, compared against the next request. Cache diagnostics is not HIPAA eligible.